The Perspective AI connector puts the controls of a customer research study in Claude's hands. A user starts by describing the question that needs an answer. From that description, Claude can design the study, write the interview guide, set the structured fields the study should capture, and launch it. Perspective AI studies are run as AI-moderated conversations with customers.